**Making an agent's edits reversible in Python (Claude Agent SDK)**

If your Python agent should be able to return files to an earlier state, the SDK has to back them up before its Write, Edit or NotebookEdit tools modify them. That feature is file checkpointing, and the switch is `enable_file_checkpointing=True`:

```python
from claude_agent_sdk import ClaudeAgentOptions

options = ClaudeAgentOptions(
    enable_file_checkpointing=True,
    permission_mode="acceptEdits",
    extra_args={"replay-user-messages": None},
)
```

The other two arguments auto-accept file edits and expose checkpoint UUIDs in the response stream. Subagent edits aren't tracked, apart from those of a skill with `context: fork` running in the foreground, and remote or network files aren't tracked either.